**Has anyone actually tested Claude's contract markups without knowing which model wrote them?**

One customer quoted on Anthropic's Claude for legal teams page reported doing so with Claude Fable 5. Its lawyers compared redlines, the marked-up edits to a document, in blind review. The customer's words were: "Claude Fable 5 feels materially different. In blind review, our lawyers found its redlines matched or beat our current model every time." This is that customer's own account of its review, and the comparison was against the model it was using at the time, which the quotation does not name.